**Two ways thinking disappears after a Claude refusal retry**

A fallback answer with no thinking has two possible explanations in the request. First, the request omitted `thinking` and so received the fallback model's default; Claude Opus 4.8 defaults to none. Sending `{"type": "adaptive"}` on the request preserves thinking. Second, the request used `{"type": "between_tools"}`, which becomes `disabled` on the retry except where the fallback entry's own `thinking` applies. That conversion is the only settings adjustment made by the client-side refusal fallback middleware, a beta feature of the Claude SDKs.